**If I attach files to a request that has the code execution tool, but Claude answers without running anything, surely no execution time is counted?**

It is counted. Under time-based billing for the Claude API's code execution tool, including files in the request means execution time is billed even if the tool is never called. The reason is that the files are preloaded onto the container, the sandbox where code would run.

Time-based billing is what applies when the request includes neither `web_search_20260209` nor `web_fetch_20260209` (or later versions). It has a 5-minute minimum, 1,550 free hours per organization each month, and a rate of $0.05 USD per hour, per container after that. Count requests with files in your usage estimate whether or not Claude runs code.